# Troubleshooting: different starting models across Claude Enterprise surfaces

**Symptom.** An admin has set an organization default model in Claude Enterprise, but members report that new conversations begin on different models depending on where they use Claude.

**Explanation.** This can be expected behavior. The same organization default can resolve to different models by surface, meaning the place where a member uses Claude, such as Claude chat or Claude Code.

**What to check.**

- *Availability.* Where the chosen model isn't available in a product, that product falls back to the recommendation.
- *Claude Code managed settings.* These can pin Claude Code's default model, although the models available to Claude Code stay governed on the Models page in organization settings.
- *Role defaults.* A custom role can carry its own default model, which overrides the organization default for its members.
- *Member choices.* A member who switches models carries that choice into the next conversation until the organization default is changed.

**Who to talk to.** For a Claude Code difference, go to the platform lead, who owns the managed settings. Surfaces are granted through the organization's roles, and the platform lead should be brought in whenever a group is granted Claude Code, so that the boundary configuration is in place when access turns on.

If the fix is to set default models per role, tell the budget owner. Per-role default models are where the spend settings begin: models cost different amounts to run, and most members run the model they see when they start a new task.